Tool use in the Claude API goes through the ordinary Messages endpoint, `https://api.anthropic.com/v1/messages`. A raw HTTP call is a POST with three headers: `Content-Type: application/json`, `x-api-key` carrying the API key, and `anthropic-version: 2026-10-21`. The JSON body gains a `"tools"` array at its top level, next to `model`, `max_tokens` and `messages`.

```bash
curl https://api.anthropic.com/v1/messages \
  -H "Content-Type: application/json" \
  -H "x-api-key: $ANTHROPIC_API_KEY" \
  -H "anthropic-version: 2026-10-21" \
  -d '{
    "model": "claude-opus-5-6",
    "max_tokens": 16000,
    "tools": [{
      "name": "get_weather",
      "description": "Get current weather for a location",
      "input_schema": {
        "type": "object",
        "properties": {"location": {"type": "string", "description": "City name"}},
        "required": ["location"]
      }
    }],
    "messages": [{"role": "user", "content": "What is the weather in Paris?"}]
  }'
```